**Our Amplitude URL is app.eu.amplitude.com. Can Claude Tag still use the sign-in option?**

No. Logging in at `app.eu.amplitude.com` means Amplitude keeps your organization's data in its EU data center, and the **Sign in to Amplitude as Claude** route in Claude Tag connects to the MCP server for Amplitude's US data center, `https://mcp.amplitude.com/mcp`. EU-hosted organizations have to use the other route, **Paste an API key**, which works with either the US or the EU data center. It takes a project API key plus a secret key generated for the connector. On that route, replace the preset allowed host `amplitude.com` with `analytics.eu.amplitude.com`.